The `auto` permission policy in Claude Managed Agents (beta) is written as `BetaManagedAgentsAutoPolicy` in the Anthropic C# SDK. With it on the agent toolset, a tool call can pause and wait for the developer's approval. The application answers from its loop over the session's streamed events, so choosing this policy means that loop has to handle paused calls. When nobody is watching the run, the loop should deny, and it should never allow every paused call.

```csharp
var toolset = new BetaManagedAgentsAgentToolset20260401Params
{
    DefaultConfig = new() { PermissionPolicy = new BetaManagedAgentsAutoPolicy() },
};
```